`report-builder`, `/report-pack` and `/monday-brief` are reporting skills in Claude's Small Business plugin. `report-builder` builds a report described in plain English, from any data source, and saves it for rerunning anytime. `/report-pack` runs saved reports on a schedule and adds a quick business snapshot for context, running `report-builder` and `business-pulse`. `/monday-brief` runs `business-pulse` and `report-builder` to produce one page for starting the week: cash, sales, pipeline, calendar and the one thing that most needs the user.